**Sending, enumerating and removing files from Python (beta)**

Putting a file on the API is a POST to /v1/files, and the result is a `BetaFileMetadata` object. Seeing which files exist is a GET on the same path, which yields `SyncPageCursor[BetaFileMetadata]`. Removing a file is a DELETE on /v1/files/{file_id}, which yields a `BetaDeletedFile`. The Anthropic Python SDK exposes these beta requests on its client object as `client.beta.files.upload(**params)`, `client.beta.files.list(**params)` and `client.beta.files.delete(file_id)`, with `**params` standing for keyword arguments.

```python
uploaded = client.beta.files.upload(**params)  # BetaFileMetadata
gone = client.beta.files.delete(file_id)       # BetaDeletedFile
```